Tomás teaches adult language classes and is building a homework-feedback prompt. He has one sample submission he likes and wonders whether he must collect more before Claude can invent test inputs.

He doesn't need any. In the Claude Cookbook recipe "Generate synthetic test data for your prompt template" (Python, Claude API), "golden examples" are optional. The `USER_EXAMPLES` list starts empty, and the code that asks for values with `input()` is commented out by default. To use his sample, Tomás uncomments it:

```python
USER_EXAMPLES = []
if input("\nDo you want to provide an example value for your variables? (y/n): ").lower() == 'y':
    example = {}
    for var in variables:
        example[var] = input(f"Enter an example value for {var}: ")
    USER_EXAMPLES.append(example)
```

`variables` is the set of double-curly-bracket placeholder names found in his prompt template. Each example added to the list is a dictionary that maps every variable name to one example value.